Token renewal and first-run attestation are both automatic for apps that reach Claude with App Attest. On a device's first use of Claude, a challenge is requested from Anthropic, the device is attested, and the verified result is exchanged for an access token. Later expirations prompt requests for new tokens without any code from the developer. The beta Swift package Claude for Foundation Models handles the sequence, relying on Apple's `DCAppAttestService` for the attestation step.